Example statement (1) in the Statement of Compliance of the NIH/FDA clinical trial protocol template, bundled with Anthropic's clinical-trial-protocol skill, commits the trial to International Conference on Harmonisation Good Clinical Practice (ICH GCP). It lists the US Code of Federal Regulations (CFR) parts applicable to clinical studies: 45 CFR Part 46, 21 CFR Part 50, 21 CFR Part 56, 21 CFR Part 312, and/or 21 CFR Part 812. It also states that NIH-funded investigators and site staff responsible for conduct, management or oversight of NIH-funded trials have completed Human Subjects Protection and ICH GCP Training.